**Skill, command and agent components**

Skill, command and agent are three of the component types that a plugin can contain in the Claude Enterprise Plugins API, where a plugin is a package extending Claude for an organization's members.

- A **skill** consists of instructions and files, and Claude loads it when a task calls for it.
- A **command** is a saved prompt. A member runs it by typing `/` followed by the command's name.
- An **agent** is a helper assistant that carries its own instructions, and Claude can hand part of a task to it.